Foragers ask a wild-mushroom guide about what they found, and now and then Claude declines to answer. The app's Python developer has sketched a helper that would spot the decline and put the same question to a backup model.

The Anthropic SDK already includes this behavior as its refusal-fallback middleware. Middleware is code that the SDK runs around each request and response. When a request sent through `client.beta.messages` returns `stop_reason: "refusal"`, this middleware sends the request again to a fallback model automatically.

Three conditions apply. The developer must register the middleware, because it runs only when registered. The calls must go through `client.beta.messages`. And if the guide streams its answers, a refusal can still reach the app with no second send, even when a fallback model remains.